`Financial year end` is the stored day-and-month field against which Anthropic's Small Business plugin resolves "this quarter," "year to date," "FYTD" and "last financial year." The plugin's currency and locale rule uses it in place of the calendar year unless the owner says calendar. Skills work out the financial-year dates once per run and reuse them. For a business whose year ends on 30 June, a request for "Q1" means July to September.